AskUserQuestion is the tool that the `review-pr` command in anthropics/claude-cookbooks tells Claude to use in step 5, after the review has been presented and before anything is posted. Claude is to ask the user two things: whether they want the review posted to GitHub, and which review action to take, choosing among APPROVE, REQUEST_CHANGES and COMMENT. Under the command's instructions, the review is posted only if the user confirms.